**`enforceConsoleSignInOrgList`**

`enforceConsoleSignInOrgList` is a Claude Desktop key that makes version 5.11492.0 or later refuse a Claude Console sign-in from an organization that isn't listed. It works with `forceLoginOrgUUID`, which holds the allowed organization IDs. Set `enforceConsoleSignInOrgList` to `true` in the same managed profile as that list. Each device needs updating beforehand: versions earlier than 5.11492.0 ignore the key, and on Linux those versions treat it as an error in `managed-settings.json`.